**Detecting whether the executor has consulted the advisor**

To learn whether an executor model has asked its advisor model for guidance under Claude Platform's advisor tool (beta header `advisor-tool-2026-03-01`), scan each Messages API response's content for a block whose type is `server_tool_use` and whose name is `advisor`. A call on an earlier turn should still count later, so carry the result forward. With the Python SDK, Anthropic's example keeps it in a variable named `advisor_called`, initialized to `False` before the loop:

```python
advisor_called = advisor_called or any(block.type == "server_tool_use" and block.name == "advisor" for block in response.content)
```